Claude for Government refuses an outdated agent helper in Claude Desktop's Code tab, while Chat and Cowork carry on unaffected. The agent helper is the part of the app that holds Claude Code, and it falls behind when the app itself is old or when the new helper hasn't been downloaded. Users in this state see **This version of Claude Desktop is too old for the Code tab**. An administrator clears it in three steps: bring the app up to date, allow the host `downloads.claude.ai`, and restart Claude Desktop.